# Design note: conventions for our MCP tunnel runbook (Claude Enterprise)

**Purpose.** The runbook lets an on-call engineer decide whether an MCP tunnel failure in Claude Enterprise lies in the connection, the certificate, or our MCP server. It needs only a few commands, but they are run per install of the tunnel stack.

**Eligibility comes first.** The engineer opens the tunnel's page in claude.ai. A **Beta** badge, a **Beta token**, or a missing **Connect tokens** section marks a research preview tunnel. Our checks hold for that kind of tunnel only on release 3.0.0 or later. Earlier releases go through the upgrade from research preview or to the Anthropic account team.

**Naming and location.** Unless a step says otherwise, Helm commands take `values.yaml` and the name `mcp-tunnel`. An install with another name uses it in place of `mcp-tunnel` in every step and command. Docker Compose commands start from the install's deployment directory. Our Argo CD and Kustomize (`kubectl apply`) installs get no separate chapter, because they follow the Helm instructions wherever the tool has none of its own.

**Coverage across installs.** For a tool-call test on several clusters or hosts, the engineer reads each proxy log and has the call repeated until all of them show a new `request completed` line. The exception is a procedure that names the install to test.

**Log window for failures.** Diagnosis uses the last 15 minutes from both the tunnel client and the proxy. On Helm:

```bash
kubectl -n mcp-tunnel logs -l app.kubernetes.io/component=gateway -c tunnel-client --prefix --tail=-1 --since=15m
kubectl -n mcp-tunnel logs -l app.kubernetes.io/component=gateway -c mcp-proxy --prefix --tail=-1 --since=15m
```